A question such as "What does this product do, and which plans include it?" may need two lookups: an overview the application already holds, and pricing that a custom tool fetches mid-conversation. The Claude Messages API does not force a choice between those routes. The overview rides in the user message, the pricing comes back in the `tool_result`, and `claude-opus-5-6` can cite both in the same reply when citations are enabled on each. Both pieces are `search_result` blocks. Placing them directly in a user message is a Messages API option, as Managed Agents takes them in tool results only.